**How do I cache Claude's thinking if `cache_control` is rejected?**

*I want the reasoning from earlier turns in the prompt cache, so I marked the thinking block itself. The Claude API responded with a 400. Does this mean thinking can't be cached?*

```text
messages.{i}.content.{j}.thinking.cache_control: Extra inputs are not permitted
```

Thinking can be cached. What isn't allowed is placing the cache breakpoint, the `cache_control` marker, on a `thinking` block. Doing that produces the `invalid_request_error` you saw.

Remove the marker from the thinking block and attach `cache_control` to a block that comes later. The thinking that precedes that later block gets cached along with it, which gives you the result you were after.